**Q: Does the claude-api skill have anything for slow responses? And do I have to learn a special syntax to tell it what I want?**

It has the `/claude-api latency-optimize` subcommand, a workflow for cutting the time per completed task in a Claude API application. No special syntax is needed. Whatever you write after the subcommand is taken as your request, whether it is a path, a change you want to try, a target or a question, and the work starts from there without asking you to repeat it:

```
/claude-api latency-optimize src/support_bot
/claude-api latency-optimize get replies under 5 seconds
/claude-api latency-optimize would streaming shorten our wait?
```

A latency request made in plain words that leads to the workflow is read the same way.